New to a florist-delivery startup, a developer is asked for two things: a script that lists who belongs to the company's Anthropic organization, and a feature in which Claude drafts greeting-card text. He wonders where to get a credential and whether one will do for both.

For the member list, the fit is an Admin API key. Organization admins create these in the Claude Console, so he asks an admin for one; it starts with `sk-ant-admin`. Placed in `ANTHROPIC_API_KEY`, it is read automatically by the default SDK client and the `ant` CLI. It covers most endpoints of the Admin API under `/v1/organizations/*`, though service accounts, federation issuers, federation rules and changes to telemetry destinations need an `org:admin` OAuth token.

The greeting-card feature needs a different credential. An Admin API key doesn't work on the Messages API, which is where text requests to Claude go.